# An annotated `switch` over `stop_reason` for the Claude API TypeScript SDK

Seven cases cover every way a Claude API Messages response can end. The response names the ending in its `stop_reason` field, and the function below, written for the TypeScript SDK (`@anthropic-ai/sdk`), turns each value into a next step.

```typescript
function nextStep(response: Anthropic.Message): string {
  switch (response.stop_reason) {
    case "end_turn":
      return "use the answer";
    case "stop_sequence":
      return "a custom stop sequence was hit";
    case "max_tokens":
      return "increase max_tokens or use streaming";
    case "tool_use":
      return "execute the tool and continue";
    case "pause_turn":
      return "resume the model";
    case "refusal":
      return "check stop_details";
    case "schema_enforcement_failed":
      return "discard the output, run no tools";
    default:
      return "unexpected value";
  }
}
```

**Lines about who ended the text.** With `end_turn`, the model brought its response to a natural finish. The next two cases trace back to settings in the request. `stop_sequence` reports that generation reached a custom stop sequence, and `max_tokens` reports that it reached the `max_tokens` limit. For that limit there are two remedies: a higher value, or streaming.

**Lines where work remains.** `tool_use` is a request from the model: it wants a tool called, so the application runs the tool and carries on. `pause_turn` belongs to agentic flows, where the model has paused and can be resumed.

**Lines where the output is not an answer.** `refusal` marks a decline for safety reasons, with details in the `stop_details` object. `schema_enforcement_failed` says that the output never matched the schema the developer supplied. It calls for the opposite handling from `tool_use`: the output is thrown away and no tool runs.